Text is only one of the things that Claude can deliver in fragments. Tool use and thinking also arrive as deltas, or incremental updates, when a Messages API response is sent piece by piece. The transport for those fragments is server-sent events, abbreviated SSE. To receive a response this way, and not all at once, include `"stream": true` in the request that creates the Message.